Marta maintains the HTTP layer of a Model Context Protocol (MCP) server for a logistics company. Her slow requests hold connections open for a long time, and picking up a dropped stream is awkward. A colleague remembers that someone proposed a fix to the protocol but cannot recall which one.

The proposal is SEP-1699, titled "Support SSE polling via server-side disconnect". Jonathan Hefner created it on 2025-10-22 as a Standards Track proposal, with pull request #1699 and no sponsor. It changes the MCP Streamable HTTP transport, which streams server-sent events (SSE), in order to mitigate issues with long-running connections and resumability. Those are exactly Marta's two complaints. SEP-1699 has Final status and records the design as accepted, so she reads it for background and takes binding rules from the current MCP specification.